**Q: email-agent demo (claude-agent-sdk-demos): which database do I point a migration at?**

Point it at `database/emails.db`. The email-agent demo in the anthropics/claude-agent-sdk-demos repository keeps its emails in an SQLite database stored in that file, and every way of running a migration targets it. With the SQLite CLI, the path is the argument to `sqlite3`:

```bash
sqlite3 database/emails.db < database/migrations/add-imap-uid.sql
```

In Bun or TypeScript code, the same path goes to the `Database` constructor imported from `bun:sqlite`:

```typescript
const db = new Database("database/emails.db");
```

The SQL scripts themselves sit one level down, in `database/migrations`, so the database file and the migration file are two separate paths in each command.